`qemu-system-x86`, `ovmf` and `virtiofsd` are the virtualization packages that Claude Cowork needs on x64 Linux so that Claude can run commands on your computer. If you installed Claude Desktop (beta on Linux) directly from the .deb file, add them with:

```
sudo apt install qemu-system-x86 ovmf virtiofsd
```

This list is for x64 only, and arm64 machines use `qemu-system-arm qemu-efi-aarch64 virtiofsd`. Installing Claude from Anthropic's apt repository makes the step unnecessary.